**What kinds of everyday requests can I make in ordinary words with Claude's Adobe Experience Manager plugin?**

The plugin's Claude marketplace listing gives several examples of tasks written in plain language. It says that a user can update a page or a campaign, schedule content, or find assets for the experience that they are authoring in Adobe Experience Manager (AEM). An author building a page, for instance, could ask for assets to go with it and also ask for an update to the page itself. The listing's exact phrases are "write plain language code to update a page or campaign" and "schedule content for search," and it names image tasks such as resizing or converting an image among the same examples.